`slack_default` and `default` look alike but mean different things in `sources`, the field that tells which level each setting's value comes from in the Claude Tag API (beta, Claude Enterprise organizations only). `slack_default` says that the value comes from the organization's Slack defaults, which an organization owner changes in claude.ai. `default` says that the built-in default applies. Neither of the two types carries an ID field.